A user who wants Segment code can ask "generate Segment implementation code from our tracking plan", and one adding a feature can ask "what tracking does this new feature need?" Other suggested requests are "model this product for tracking", "audit our current analytics" and "design a tracking plan for our app". All five come from the how-to-use guidance in the Claude plugin marketplace listing for Product Tracking Skills.